Continuing a session that belongs to a different account or API key makes `claude -p` stop, under a change that began rolling out with Claude Code 2.1.341. Anyone who does want the run to go ahead has two ways to let it continue: setting `CLAUDE_CODE_DISABLE_ACCOUNT_DIALOG=1`, or passing the flag `--allow-account-switch`.